Weeks ago, a freelance web developer named Kofi installed a Claude Code plugin from a third-party marketplace, the catalog that another company runs. Its author keeps announcing new versions, but his copy never changes, even though his plugins from `claude-plugins-official` stay current.

The cause is the auto-update default. Claude Code updates plugins on its own only when their marketplace has auto-update turned on. Outside the official marketplaces and those added from claude.ai, most marketplaces have it off by default, including the community marketplace, third-party marketplaces, and local development marketplaces.

Kofi can run `/plugin` in a session, go to the **Marketplaces** tab, select that marketplace, and turn auto-update on. For a one-time update, he can instead run `claude plugin update <plugin>@<marketplace>` in his shell.